**Q: We have dozens of repos. When creating a Claude Code project, I figured I'd attach all of them up front so nothing is missing later. Good idea?**

Better to hold back. In the **New project** dialog for Claude Code Projects (public beta), the optional **Context** field is where you add the GitHub repositories the project works on, and the guidance is to add the ones most tasks need, not every repository the work could conceivably touch. You aren't locked in, because more can be added afterward in **Project settings > Environment**. **Context** also accepts files, folders, and Google Drive folders that threads, the project's worker sessions, should read. Click **+** for each item you add.